**Q: I get that reranking helped the answers in the Claude Cookbook RAG guide, but why would it move the retrieval metrics, precision and MRR?**

The Claude Cookbook guide "Retrieval augmented generation" (July 2, 2024) gave a separate explanation for each metric. Precision was improved by using the reranker, the step in which Claude selects the most relevant search results, to reduce the number of documents shown to the LLM. MRR (Mean Reciprocal Rank) was "likely" improved by asking Claude to rank the relevance of each document in order, so that explanation is offered as probable and not as proven. Both observations came from a recorded run with Claude 3 Haiku generating and Claude 3.5 Sonnet judging, and absolute values are expected to differ on current models.